A modal in Zoom's sample CRM app relies on a route, `/api/calls/[id]`, that a review found to be missing. Naming also disagreed across the middleware matcher and routes, where the singular `/call-log` appeared alongside the plural `/call-logs`. Both issues were listed as contradictions and drift by the Zoom plugin for Claude, whose phone skill examined the CRM-Sample repository (https://github.com/zoom/CRM-Sample) in its reference file `crm-sample-validation.md`.